**I assume the clinical-trial-protocol skill only skims the template's headings before drafting Sections 1-6, and that it aims for short text. Correct?**

Both assumptions are mistaken. Step 2 (Clinical Protocol Foundation) of the clinical-trial-protocol skill in Anthropic's anthropics/healthcare repository tells Claude to read the selected protocol template file in its entirety. From the template and the shared guidance, Claude is to internalize the NIH template structure for Sections 1-6, the content depth targets, the table formatting guidelines, and intervention-specific terminology, meaning device wording versus drug wording. On length, the stated quality principles are "comprehensive over brief, specific over generic," so the instruction favors full and particular content over short or general text.